**My non-interactive Claude Code session still shows "running" to its host after the turn ended. That's a bug, right?**

On Claude Code v2.1.269 or later it is the default behavior. A non-interactive session keeps reporting a running status past turn end while background work, such as a background agent or a workflow run, is still live. The purpose is to keep a host that watches the status, such as a remote session list, from announcing mid-work that Claude is waiting for your input. Background shell commands are the exception: a dev server, for instance, doesn't hold the running status.

Versions before v2.1.269 lack this default. To hold the running status on them, set:

```bash
export CLAUDE_CODE_BG_TASKS_REPORT_RUNNING=1
```